Before writing anything, the sub-agent that drafts a proof must catch up on the whole attempt, so it starts with five things: the problem (`DIR/problem.md`), its notes (`DIR/notes.md`), the summary (`DIR/summary.md`), the claims ledger (`DIR/ledger.md`) and the last round's results. Those results are the newest `DIR/round{R}_q*.answer.md` files listed in `DIR/index.md` as answered and not DEGENERATE. Earlier rounds' files and `DIR/extra_q*.answer.md` are available by name. This reading order belongs to the judge's proof-draft step in `/math-proof:siege`, a skill of the math-proof Claude Code plugin.